**Q: `bedrock-mantle` speaks the Messages API, so it gets new Claude features at the same moment as the Claude API, right?**

Sharing the Messages API doesn't set the timing. Amazon Bedrock `bedrock-mantle` follows the Amazon Bedrock release schedule, and so does Amazon Bedrock `bedrock-runtime`. AWS operates both.

The AWS route that tracks the Claude API closely is Claude Platform on AWS, which Anthropic operates and which you access through your AWS account. New features typically become available there the same day as on the Claude API. "Typically" matters: Claude Platform on AWS has some feature limitations, so check them for the particular feature you plan to use before assuming it is there.